**Which flashcard comes up first**

A law student who sits down to drill should see overdue material before fresh material. For that, unmastered cards whose review date has arrived (`next_review <= today`) lead the session, and never-attempted cards follow them. Mastered cards stay out of the queue unless it is empty: with no due cards and no new ones, Claude is to ask the student about reviewing mastered cards for decay prevention. This ordering belongs to `--drill`, the study-session mode of the flashcards skill (`/law-student:flashcards`) in the claude-for-legal law-student plugin from Anthropic.